**Help thread: "I want a fixed output shape and thinking in the same call"**

**Developer:** I'm on the Claude API with Claude Sonnet 4.6 (`claude-sonnet-4-6`) and extended thinking, the deprecated setting with a fixed `budget_tokens`. I set `tool_choice` to my `record_invoice` tool so that it always gets called. Now I get a 400 `invalid_request_error`: `Thinking may not be enabled when tool_choice forces tool use.`

**Responder:** A named tool counts as forcing tool use, and so does `any`. While extended thinking is enabled, `tool_choice` has to be `auto` or `none`.

**Developer:** I tried another route. I ended the request with a prefill, meaning I wrote the opening of the assistant's reply myself. The error is gone, but the response has no thinking block.

**Responder:** That outcome is silent by nature. The API checks whether the assistant turn in progress starts with a thinking block. If it doesn't, the request is served with thinking off and nothing is reported. A request that ends with a prefill is one of two ways this happens.

**Developer:** I removed the prefill and went to `auto`. The tool gets called, and my loop sends the result back along with only the tool call from the assistant turn.

**Responder:** That is the second way. Code that drops the thinking block during a tool loop leaves the turn without its required opening, so thinking is off for that request too. Return the assistant turn whole, with its thinking block first.